# Named profiles in Claude Desktop on 3P with Amazon Bedrock

A named profile is an entry in a device's AWS config file that supplies AWS credentials. Claude Desktop on 3P can use one for Amazon Bedrock inference, which suits developers who already work with the AWS CLI. Each device needs AWS CLI v2 and a definition of the profile.

In the **Bedrock credentials** card of the in-app configuration window, this approach appears under the **Credential kind** called **Cloud vendor profile**. The other approaches have their own labels: a bearer token is **Static API key**, in-app AWS sign-in is **Interactive sign-in**, a credential helper is **Helper script**, and identity provider sign-in is **Identity provider sign-in (OIDC)**.

Two values make up the core of a named profile setup: the AWS region and the **AWS profile name**, such as `claude-desktop`. **AWS config directory** stays empty unless the AWS files live somewhere other than `~/.aws`. The remaining fields, **AWS CLI path**, **Bedrock base URL** and **Bedrock service tier**, are optional.

The service tier field maps to `inferenceBedrockServiceTier`, an enum available since version 1.5186.0. Its two values are `flex` and `priority`, and the chosen one travels as the `X-Amzn-Bedrock-Service-Tier` header. An administrator who wants on-demand service doesn't set it.

The region choice affects the model entries as well. Models are listed by inference-profile ID, for example `us.anthropic.claude-sonnet-5`. When the region is an AWS GovCloud (US) region, matching `us-gov-*`, the IDs use the prefix `us-gov.` instead of `us.`, and the firewall allowlist for those regions uses the FIPS endpoints.